A form-builder product turns each customer's form into a definition of the JSON that Claude should return. The generator copies whatever it finds, including real sample entries, into that definition. A developer writing the generator's rules asks whether Claude Platform forbids any content there.

One rule is explicit. With structured outputs in the Claude Messages API (`/v1/messages`), protected health information (PHI) must not be included in JSON schema definitions. The rule holds even though structured outputs are eligible for HIPAA readiness, one of Anthropic's data handling arrangements.

The schema is handled differently from the rest of the request. Prompts and Claude's outputs are not stored, while the JSON schema is cached for up to 24 hours since last use. Strict tool use (`strict: true` on tools) runs on the same grammar pipeline. A generator that emits only a description of the shape, with no copied entries, keeps such data out of the cached schema.